A solo developer classifies product reviews with Claude, and his eval is small and inexpensive. He wonders whether a careful search path is worth the bother when he could simply try every model at every effort level.

On dollars alone, the saving may be slight. The careful path is the staircase walk: a monotone route through a grid of model tiers and effort notches that visits roughly (tiers + effort notches) cells instead of (tiers × effort notches). In one measured program, the full grid cost about $20 all-in, which leaves little to save.

On cheap evals the walk buys pre-registrable discipline more than dollars. For the review classifier, that means he can commit to the quality floor and the search procedure before seeing results. He should weigh the walk on that benefit.